**Test plan: thinking settings that the Claude API must refuse (Anthropic PHP SDK)**

A wrapper around `$client->messages->create(...)` in the Anthropic PHP SDK can be tested against the rules for extended thinking, the feature in which Claude reasons before it answers. Two request settings matter: the `thinking:` argument and the effort level in `outputConfig:`. A thinking budget means the value `['type' => 'enabled', 'budgetTokens' => N]`.

| Model | Setting under test | Expected result |
|---|---|---|
| Claude Opus 5.6, Sonnet 5.6, Opus 5.5 | `['type' => 'disabled']`, any effort | 400 |
| Claude Opus 5.6, Sonnet 5.6, Opus 5.5 | thinking budget | 400 |
| Claude Opus 5 | `['type' => 'disabled']`, effort `high` or lower | accepted |
| Claude Opus 5 | `['type' => 'disabled']`, effort `xhigh` or `max` | 400 |
| Fable / Mythos 5/5.1/5.2, Opus 4.7+, Sonnet 5+ | thinking budget | 400 (removed) |
| Opus 4.6, Sonnet 4.6 | thinking budget | deprecated |
| Models older than Claude 4.6 | thinking budget | the mode to use |

Cases that set no effort run at the model's default. Claude Opus 5 defaults to `high`, which is within the range where disabled thinking is accepted. Opus 5.6, Sonnet 5.6 and Opus 5.5 default to `medium`, and effort is the control for thinking depth on those three, so the wrapper should expose it there in place of an off switch.

For the older models, add boundary cases on `budgetTokens`, which must be at least 1024 and strictly below `maxTokens`. With `maxTokens: 16000`, the values 1024 and 15999 are valid, while 1023 and 16000 are not.

A refused request can be inspected in the test like this:

```php
try {
    $client->messages->create(
        model: 'claude-opus-5-6',
        maxTokens: 16000,
        thinking: ['type' => 'disabled'],
        messages: [['role' => 'user', 'content' => 'Hello']],
    );
} catch (\Anthropic\Core\Exceptions\APIStatusException $e) {
    echo $e->type?->value;
}
```